**Using OneLogin's provisioning activity log to verify a Claude fix**

The OneLogin provisioning activity log is where an admin verifies a re-sync to Claude after fixing an email mismatch between SCIM provisioning and single sign-on (SSO). The admin looks for errors, confirms that updated emails appear, and checks a sample of provisioned people to see that their emails match the format SSO sends. Only then are people asked to retry. An affected person clears browser cookies for claude.ai and logs in via SSO. This applies to Enterprise plans and Console organizations using SCIM.